In the Claude for Manufacturing plugin, the `custom-connector` skill builds nothing when it lands on Tier 1 or Tier 2 of its seven-tier access ladder. Tier 1 means the vendor already ships an MCP server, and Tier 2 means a community MCP server exists. On either rung the whole output is setup instructions for the customer's admin, since an existing MCP "is a setup task, not an engineering one." The skill describes these instructions as "the most common and most valuable output this skill produces."